**Why overfitting and leakage undo an eval hill-climb**

Hill-climbing on an eval means improving a Claude-powered app in rounds: run a fixed eval, study failures, change the app, and run again. The cases are divided into a train split, which may be studied, and a held-out test split, which measures whether the changes worked. Two mistakes break that arrangement.

The first is memorizing. A proposed change should describe the failure *behavior*, meaning what the model does wrong, and leave out the failure *content*, meaning the particulars of the cases where it went wrong. Suppose a support bot fails three train cases by answering before it has asked which product the customer owns. A general rule would tell it to establish the product first. A memorized fix would paste the product names and customer phrases from those three cases into the prompt. Copying specific nouns or phrases out of train cases is the quickest way to an overfit change, one that lifts the train score and leaves held-out cases where they were.

The second is leaking. The file `trajectory/scores.tsv` shows how each case has moved across rounds, which makes it useful for picking cases to focus on. It must be filtered to train rows only before that use. If movement in test rows shapes the next proposal, the held-out signal has leaked into the change.

The analyzer, a subagent that reads transcripts and proposes the round's change, is briefed with the same boundary. Its prompt contains the current artifact, the train-split rows of `results.jsonl` (each with the case's full `grade` dict) and their transcripts, the target metric with its direction, the guardrail metrics that must not regress, the off-limits list and the metric's noise floor. The prompt also tells it not to reference test cases.